**When users sign in to Claude for an Enterprise Admin Console deployment, does Anthropic keep their actual session tokens? And what else gets recorded?**

Anthropic keeps sign-in records, but not the secret values. The records cover browser sessions, sign-in attempts, and the tokens Anthropic issues to users' apps at sign-in. For each session's secret and each token, what is stored is a hash, not the value itself.

A record can include details such as the person's email address, IP address, user agent, location down to the city, sign-in method, and the time. These records concern Claude sign-in. Anthropic doesn't hold the tokens from users' sign-ins to your inference provider.